**Briefing: Substrate Claim Status in the Claude marketplace**

Substrate Claim Status is a plugin listed in the Claude marketplace. Its purpose is to let a user check the status of a healthcare claim without leaving Claude. Using it requires a Substrate account.

**How an inquiry is handled.** The marketplace listing describes three things that Substrate does with a claim inquiry. First, it routes the inquiry to the appropriate payer, meaning the party responsible for paying the claim. Second, it requests payer-specific matching information when that information is needed, so the request is conditional rather than part of every inquiry. Third, it returns results that the listing calls concise and normalized.

**Who it is for.** The listing says these results are returned for authorized revenue-cycle teams. Revenue-cycle teams are the staff who manage billing and the collection of payment for healthcare services, and the word "authorized" is part of the listing's description of the audience.

**What it is meant for.** Three uses are named in the listing:

- following up on aging claims, which are claims that have stayed open as time passes;
- investigating outstanding A/R, or accounts receivable, the money that is owed but has not yet been collected;
- reducing manual payer follow-up, the work of staff chasing payers by hand for updates.

The routing, the handling of matching information and the reduction in manual follow-up are all claims made in the plugin's own marketplace listing.